**I assumed the Claude API would notice duplicate prefixes in simultaneous calls and only charge the full rate once. Doesn't it?**

It doesn't. Launch N requests at the same moment with an identical prefix, and all N pay full price. Prompt caching lets a request reuse a prefix that an earlier request stored, but a stored entry becomes readable only once the response that creates it begins streaming. Simultaneous requests are all still writing, so none of them has anything to read from the others.

Say you score eight résumés in parallel against one long rubric marked with `cache_control`. That burst gets no cache savings among its eight calls. To get reads, let one call start streaming first and release the other seven afterwards.